An agency developer inherits an older Next.js site for a music school, organized under a `pages/` folder. He must add a server endpoint that hands out signed passes for video lessons and turns away requests that use the wrong HTTP method.

The Pages Router example in the Zoom plugin, a partner-built Claude plugin in Anthropic's knowledge-work-plugins repository, places the Zoom Video SDK signature endpoint in `pages/api/signature.ts`:

```typescript
// pages/api/signature.ts
import type { NextApiRequest, NextApiResponse } from 'next';

export default function handler(req: NextApiRequest, res: NextApiResponse) {
  if (req.method !== 'POST') {
    return res.status(405).json({ error: 'Method not allowed' });
  }

  const { topic, role } = req.body;
  // build and sign the JWT here
  res.status(200).json({ signature });
}
```

Any request other than POST receives status 405 with "Method not allowed". A POST supplies `topic` and `role` in `req.body`, and the handler answers with status 200 and `{ signature }`, the signed JWT session token.